A vintage jewelry seller named Odile has a column of tags on her brooch listing that she wrote months ago. Some feel too broad, some too obscure, and she wants a verdict on each one.

The compare-keywords skill, part of the Keyword Research for Etsy plugin in the Claude marketplace, gives that verdict. It takes a list of Etsy keywords or tags and compares them on two measures: estimated searches and competing listings. Then it says which to keep, which to swap and which to drop. The skill is meant for exactly her case, when a seller pastes tags or keywords, and also for the narrower question of which phrase is better. Odile pastes her brooch tags into Claude and asks which ones deserve their place; the search figures behind the answer are estimates.